At a trade show, an account manager meets someone from a company that is not among his assigned accounts. Back at the hotel he asks Claude, connected through the Common Room plugin, to look the company up.

The plugin's `Me` context guide covers this case. Claude knows his segments from `Me`, the Common Room object for the signed-in user, and when a requested account falls outside them the guide tells Claude to note: "This account doesn't appear to be in your segments — would you still like me to research it?" The message flags the territory boundary and leaves the decision with him. This follows the guide's broader approach in Anthropic's knowledge-work-plugins repository, where results stay within the user's own segments by default and widen when the user asks for a broader view.